A contributor is trying out the science lesson planner from Anthropic's anthropics/k12-teacher-skills repository in a setup with no standards connector attached. She wonders whether it will stop or carry on.

The `k12-lesson-plan-creation` skill covers both cases under Step 2, "Ground in standards", in its SKILL.md. The condition is whether the Learning Commons Knowledge Graph is connected; this is the Claude connector that supplies academic standards across all 50 states and is included for all teachers using Claude for Teachers. If it is connected, Claude is told to use the Science section of this file:

```
references/learning-commons-kg.md
```

If it is not connected, Claude proceeds from best knowledge and adds a disclaimer footer. In her setup the instructions therefore call for a finished lesson plan that carries the footer.